# How to configure GitHub variables and secrets for a fork of the Long-Horizon Coding Agent Demo

Anthropic's archived riv2025-long-horizon-coding-agent-demo repository builds full-stack applications from GitHub issues. Its LEARNINGS.md lists the settings a fork needs for all workflows to work. Workflows read repository variables as `${{ vars.NAME }}` and secrets as `${{ secrets.NAME }}`.

**1. Add the three secrets:** `AWS_ACCESS_KEY_ID`, `AWS_SECRET_ACCESS_KEY` and `AWS_AGENTCORE_ROLE_ARN`.

**2. Set the region.** All 5 workflows use `AWS_REGION`, for example `us-east-1`.

**3. Identify the agent and account.** Both `agent-builder.yml` and `stop-agent-on-close.yml` need `AGENTCORE_AGENT_ID` and `AWS_ACCOUNT_ID`.

**4. Name the approvers.** The `poll-and-trigger` job in `issue-poller.yml` reads `${{ vars.AUTHORIZED_APPROVERS }}`, a comma-separated list of GitHub usernames such as `githubuser1,githubuser2`. Leave that workflow's hardcoded labels (`agent-building`, `agent-complete`, `tests-failed`) alone, since LEARNINGS.md calls them intentional constants.

**5. Copy four values from the CDK outputs** for `deploy-preview.yml`: `SCREENSHOTS_BUCKET_NAME`, `PREVIEWS_BUCKET_NAME`, `PREVIEWS_CDN_DOMAIN` and `PREVIEWS_DISTRIBUTION_ID`. The workflow was already reading its bucket names, CloudFront domain and distribution ID from repository variables.

**6. Create `APP_CDK_STACK_NAME`** with the application's stack name, such as `myapp-stack`, and make `deploy-preview.yml` use it. LEARNINGS.md recommends two edits to that file. The line `AWS_REGION: us-east-1` becomes:

```yaml
AWS_REGION: ${{ vars.AWS_REGION }}
```

The hardcoded stack flag in the CDK deploy step becomes:

```yaml
--stack-name ${{ vars.APP_CDK_STACK_NAME }}
```